A member of a Claude Team plan may have personal usage remaining and still be told that a limit was hit. The cause is a cap on the combined usage of everyone on the team, which is tracked apart from each member's own limits. Claude reports this shared team limit with one of two messages: "You've reached your team's shared daily usage limit" or "You've reached your team's shared weekly usage limit."